# Briefing for users: what the TRES balance validation skill needs, drops and delivers

**Purpose.** The TRES Finance plugin for Claude Code includes `tres-asset-balance-validation`, a skill that checks EVM wallet balances in TRES Finance against DeBank and reports discrepancies.

**What to set up.** A DeBank API key belongs in the plugin settings under the name `DEBANK_API_KEY`; keys are obtained at https://cloud.debank.com. Claude takes the value from the plugin's user config, and the skill instructs it not to request the key in chat. A missing or empty key ends the run, with a message saying that DEBANK_API_KEY is not configured and should be added via the plugin settings.

**What the regular comparison leaves out.** Two kinds of token are removed:

- *Low-priced tokens.* A fiat-value filter discards every DeBank token whose `price < 0.01`. Such tokens take no part in matching, are not displayed and are not reported.
- *Position NFTs.* Tokens such as `UNI-V3-POS`, `UNI-V4-POS`, `RCL`, `SAB-LOCKUP`, `SLP` and `STEER` come out of the regular balance comparison. Their place is taken by rows for the underlying tokens of the DeFi positions.

**What comes back.** The skill writes two files to the outputs directory:

| Output | Features |
|---|---|
| Interactive HTML file | Dark theme, filter buttons, collapsible wallet cards, a dedicated DeFi Positions section for each wallet |
| PDF report | Landscape A4, every wallet table expanded, built with reportlab |